A university's IT director is bringing each faculty's Claude organization under shared administration by the parent organization. She has been asking around to learn whether faculties approved and how far the setup has progressed.

This is Centralized Management, and the Claude Compliance API activity feed (`GET /v1/compliance/activities`) records it. `parent_organization_centralized_management_organization_updated` means an organization's approval of the setup changed, or its administrators were reminded to approve. `parent_organization_centralized_management_setup_updated` covers the setup being started, abandoned or completed, its proposed administrators changing, or remaining organizations being force approved. Enrollment of the parent appears as `parent_organization_centralized_management_enrolled`, and unenrollment as `parent_organization_centralized_management_unenrolled`.

```http
GET /v1/compliance/activities?activity_types[]=parent_organization_centralized_management_organization_updated
```

That type covers reminders too, so not every entry is an approval.